An NDA that passes every screening condition can go to signature under the organization's standard delegation of authority, without a counsel review step. That routing belongs to the GREEN classification in the triage-nda skill from Anthropic's legal plugin, published in the knowledge-work-plugins repository. It comes with a caveat stated in the skill itself, which tells Claude: "You assist with legal workflows but do not provide legal advice. All analysis should be reviewed by qualified legal professionals before being relied upon."